**What does a developer actually set up to start charging Claude API usage to customers' own accounts?**

The feature for this is linked billing, which Anthropic announced in beta on November 17, 2026, and builders start with two steps. First, create an OAuth app in the Claude Console. Second, add `billing_policy` to the requests that the customer pays for. Usage on those requests is billed to the customer's Claude Platform organization, and the customer has no API key to paste. Both organizations must pay Anthropic directly, and someone with the Admin or Billing role in the customer's organization must approve the link.